**We upgraded a project, and now an unfamiliar `chan_` ID shows spend in our report. Is that a new project, and how do I see what it's called?**

It may be the same project. After an upgrade, reports from the Usage and Cost Analytics API (beta header `analytics-usage-cost-2026-08-24`) can list a project under two IDs: one that starts with `claude_proj_` and one that starts with `chan_`. That's expected behavior.

For the name behind a `chan_` ID, call Get Project Usage. Get Chat Project Usage is the wrong call for those IDs. Be aware that `project_name` from Get Project Usage is `null` for a private project, a deleted project, or a project with no name.